A code-review bot resends a long style guide with every pull request. Its maintainer suspects that much of the input is reused from earlier calls, but the team's own logs lump all input into one column.

Each row of `GET /v1/organizations/analytics/usage`, part of the Usage and Cost Analytics API, separates those quantities:

| Field | What it counts |
|---|---|
| `uncached_input_tokens` | input not served from the cache |
| `cache_read_input_tokens` | input read from the prompt cache |
| `cache_creation.ephemeral_5m_input_tokens` | cache writes, 5m variety |
| `cache_creation.ephemeral_1h_input_tokens` | cache writes, 1h variety |
| `output_tokens` | tokens the model generated |

Cost levers act on exactly these quantities. Comparing `cache_read_input_tokens` with uncached input gives the bot's real cache hit rate. The report spans the whole organization, so the maintainer first confirms that the rows plausibly match the bot's models and volume.